# Reference card: tool versions for Claude Haiku 5.5

Tools used through the Messages API have versioned names, and several need updating when code moves to Claude Haiku 5.5. Which rows apply depends on the model being left behind.

| Tool | Applies when starting from | Change |
| --- | --- | --- |
| Computer use | Any earlier Haiku model | Replace `computer_20250124` with the `computer_toolset_20260801` toolset. `computer_20251124` works too on Amazon Bedrock. |
| Code execution | Claude Haiku 3.5 or earlier | Replace `code_execution_20250522` with `code_execution_20250825` or later. |
| Text editor | Claude Haiku 3.5 or earlier | Use `text_editor_20250728`. |

The last two rows are additions. Code on Claude Haiku 3.5 or Claude Haiku 3 makes every change that Claude Haiku 4.5 code makes, then these. It also needs handling for two stop reasons, `refusal` and `model_context_window_exceeded`, and a review of its prompts.

## Notes for agents that work with images

**Coordinates.** Some agents rescale points or bounding boxes themselves. That calculation must use Claude Haiku 5.5's own long-edge and visual-token limits: the model downscales images above 2,576 pixels on the long edge or 4,784 visual tokens. With different limits the coordinates can be off, and no error signals the problem.

**Token budgets.** Visual tokens are the tokens counted for an image, and large images consume more of them on Claude Haiku 5.5, which increases cost. An image of 2,000 by 1,500 pixels costs about 2.5 times as many visual tokens as on Claude Haiku 4.5. Identical text also produces a higher count, and adaptive thinking runs on requests that omit `thinking`. Recount prompts, then revise `max_tokens` limits and cost estimates.